An architecture firm's sync job lists everything that Claude Tag knows about in Slack and applies standard settings. A few entries match no named channel, and the developer hunts for a field that would filter them out.

They may be group direct messages, and no such field exists. In the Claude Tag API (beta, available only to Claude Enterprise organizations), a group direct message's Slack ID has the same form as a channel's. Claude's use in one sets it up like a channel: it has an ID, is listed, and can be read.

Neither the ID's form nor the object marks it. The signal is the error message of a rejected change. Sending settings in an update returns `400`, and the message identifies the entry as a group direct message. The job can read that message, record the entry under its Slack IDs, and skip it in later runs.